Marcus usually defends his employer, a hotel group, but this time the company is bringing the claim. He worries that a tool used to his defense work will log the case on the wrong side.

The `/matter-intake` skill in the litigation-legal plugin (Anthropic's claude-for-legal repository) handles this through the `## Side` setting in the practice profile, the plugin's `CLAUDE.md` configuration file. When `## Side` is `plaintiff`, `defense` or a "both — default X" variant, the skill tells Claude to pre-fill the role from that default and confirm it. When the setting is `varies by matter`, Claude is told to ask cold, with nothing pre-filled.

If Marcus's profile says `defense`, the confirmation is where he changes the role to `plaintiff`. The skill also instructs Claude never to silently assume a posture that the practice profile hasn't set.